A trade journalist preparing an article on automated help desks needed an executive's own words on whether the goal was cutting effort or improving answers. Anthropic's customer case study on Intercom contains such statements from Fergal Reid, Intercom's VP of AI. Speaking about Intercom's use of Claude, which powers its AI agent Fin, Reid said: "With Claude, we're not just automating customer service—we're elevating it to truly human quality." He connected this to letting support teams think more strategically. On how the company approaches development, he said: "We build product at the very boundary of what's possible." Both lines are Reid's characterization of Intercom's work and should be attributed to him. They fit his explanation that Intercom "never wanted to build a deflection engine" and believed in truly resolving customer questions.